**When skills misfire or conventions slip in Claude Code**

Skills that fail to trigger correctly, or project conventions that Claude loses track of, can be signs of a Claude Code setup carrying too much. Each extension you add takes up part of Claude's context. An excess can fill the context window, and it can also introduce noise that lowers Claude's effectiveness. This trade-off between adding features and what they consume is their context cost.